**Q: If the `siege` judge sends out extra queries during the draft step, it holds off on `proof.md` until the answers come back, right?**

No, it writes the draft anyway. The DRAFT BRIEF of the math-proof plugin's `siege` skill tells the judge sub-agent to write `DIR/proof.md` in that step regardless of whether it also writes extra queries, the `DIR/extra_q{k}.md` files in the run directory DIR that target a load-bearing point. If the judge does write some, they are answered and the judge is invoked once more. The same step has two other requirements: the judge rewrites its running notes in `DIR/notes.md`, and it replies in under 150 words.